**`permissions.allow` and Claude Code plugin subagents**

`permissions.allow` is a setting in Claude Code's `settings.json` or `settings.local.json` that holds permission rules. It gives a user a way to grant permissions that a plugin subagent needs, which is useful because subagents loaded from a plugin ignore the `permissionMode` frontmatter field. Mind the scope before adding anything: rules placed in `permissions.allow` cover the entire session and can't be treated as applying to the plugin subagent alone.